**The `claude-pr-steward-watching` label**

`claude-pr-steward-watching` is an example of a PR Steward label on a pull request. While a pull request has such a label, Claude Code doesn't start a watch on it, a watch being Claude's ongoing work on the pull request after `/ship`'s review or after you type `/steward`. If you want to take over the pull request, stop PR Steward and pull the branch.